Raising `mcp.max_result_bytes` above its default doesn't let a self-hosted Claude Managed Agents server take larger MCP responses, because the server refuses any response over 8 MiB regardless. The setting (environment variable `CMA_MCP__MAX_RESULT_BYTES`) is the most bytes of one MCP tool result that a session keeps, and the server drops whatever lies beyond it. Its default is `8388608`, which is 8 MiB, and its minimum is `1024`.